**Where the chat buttons come from**

The clickable buttons for actions in the chat of Anthropic's Email Agent Demo are produced while the conversation is under way. The agent takes an existing action template, such as one for sending a payment reminder to ACME Corp, and supplies the values that vary per execution, such as an invoice number. The result is displayed as a button for the user. The demo's `action-creator` skill calls these parameter-filled results action instances.